The board-minutes skill of Anthropic's corporate-legal plugin begins by telling Claude to check `## Matter workspaces` in the practice-level CLAUDE.md. When `Enabled` is `✗`, which is the default for in-house users, the skill uses practice-level context and the matter machinery stays invisible. When workspaces are enabled but no matter is active, Claude asks which matter the work is for and offers two answers: say `practice-level`, or run this command:

```
/corporate-legal:matter-workspace switch <slug>
```